A city zoning code assistant caches a long ordinance, and its developer is writing a function to forecast how much cheaper a retry on another model will be after a refusal. His first draft copies the refused request's prompt size and multiplies it by a price.

Three rules set the size of fallback credit, the Claude Platform beta behind that discount (header `fallback-credit-2026-07-01`), and the forecast needs all of them:

- **Whose count:** the prompt is measured as the fallback model, the one serving the retry, counts it.
- **Upper limit:** the amount never goes above what the refused request read from its cache.
- **Price basis:** the cache is valued at the 5-minute write price.

The function should therefore use the fallback model's count and rates, cap the tokens at the refused request's cache reads, and allow for a result of zero.